**Deleted remote sessions in the Compliance API**

Deleted remote sessions are not returned by the Compliance API. This holds for both endpoints that cover remote sessions, which are Cowork sessions running in Anthropic-managed cloud environments: List remote sessions (`GET /v1/compliance/apps/sessions/remote`), which returns metadata, and the messages endpoint, which returns transcripts. Deletion is not among the listed `status` values either, which are `active`, `paused`, `archived`, `failed` and `pending`.